**Q: Why would my self-hosted Claude Managed Agents server start making model calls with the base URL from my shell after I brought the Docker Compose stack up?**

Compose picked up the value from your terminal. If `ANTHROPIC_BASE_URL`, `ANTHROPIC_API_KEY`, or `ANTHROPIC_AUTH_TOKEN` is set where you run Compose commands, Compose passes the value to your server, and the server uses it for model calls. Clear all three in that terminal before you run Compose commands:

```bash
unset ANTHROPIC_BASE_URL ANTHROPIC_API_KEY ANTHROPIC_AUTH_TOKEN
```

Do this when you redeploy an old release during a rollback, and again when you later turn idle cleanup back on. Keep in mind that `docker compose up --build -d` stops running sandboxes, so wait until no session is running before you rerun it.